The Product Counsel Plugin in Anthropic's claude-for-legal repository is meant for four roles. Product counsel use it for launch review, feature risk assessment and maintaining the calibration, which is the record of what the company blocks at launch. Product managers use it for self-serve "is this a problem?" triage. Marketing uses it to review claims before ship. The general counsel (GC) or legal leadership uses it for feature risk assessments on escalated items.